**Q: I was about to hand-write a TypeScript interface for the `multiagent_20261001` config and the run events. Worth doing?**

No, use the types the SDK ships. For Claude Managed Agents (beta), the SDK release that adds dynamic workflows includes `BetaManagedAgentsMultiagent20261001Params` for the `multiagent_20261001` block, under that same name in TypeScript and in Python. It describes the value you pass as `multiagent`:

```typescript
multiagent: { type: "multiagent_20261001", workflows: { type: "enabled" } }
```

That release also has a type for every `workflow_run.*` event, so your event handling is covered too. If your installed version lacks these types, it predates dynamic workflows and should be upgraded. Don't cast the block or the events to get an older SDK to accept them.